**Q: We're starting to use the Product Counsel plugin from claude-for-legal, but our legal team has never written down a launch checklist. Does the launch review have anything to fall back on?**

Yes. The launch-review skill of the Product Counsel plugin (`product-legal`, in Anthropic's GitHub repository anthropics/claude-for-legal) ships a reference document titled the Eight-Category Launch Review Framework. It is the default for teams that don't have a framework of their own, and it was adapted from internal product-legal practice. Each category has a key question and an auto-skip condition, meaning a circumstance in which that category is passed over. The filename can mislead you: the document lives at `product-legal/skills/launch-review/references/seven-category-framework.md`, although it describes eight categories.